**Q: People post bug reports in our channel without tagging. I expected Claude Tag to start investigating them by itself since it reads everything. Why doesn't it?**

Reading the channel isn't enough to trigger that work. Under the default **Respond automatically** option, Claude Tag starts a working session for an untagged message only when someone in the channel has told it to pick up that kind of work. A working session is what Claude opens in a message's thread when the message needs investigation, tools, or a longer exchange, and it posts the work in that thread.

To get the behavior you expected, tell Claude in that channel which kind of untagged message to take on and ask it to remember. Otherwise, @-mention Claude on the individual report.